An empty maintenance section with no explanation would be read as "no open maintenance" when the truth is "we could not see it." To prevent that misreading, a morning report produced without Limble or any other live CMMS (maintenance system) connector fills its "maintenance work orders in progress" line from the maintenance export if there is one, and otherwise drops the line and states the omission. The rule, and the rating of this loss as minor, come from the `daily-production-report` skill in Anthropic's Claude for Manufacturing plugin.